**Reading a BLEU score for a legal summary**

A BLEU score expresses the precision of n-gram matches (matches of short word sequences) between a generated summary and reference summaries. When the score is higher, the generated text contains phrases and terminology similar to those in the reference summary. The metric comes from machine translation, where it was first developed, but it can be adapted to summarization tasks. For developers who summarize legal documents with the Claude API, BLEU is one of the metrics that can go into the empirical evaluation of a prompt before production.